**Update Bundle Repositories and access that a removal leaves**

Update Bundle Repositories, in the Claude Tag API (beta, Claude Enterprise only), can remove a repository from a Bundle or clear a list without ending Claude's access. A session can write to a repository if any of its Bundles grants write access, even when another Bundle grants only read-only access. Bundles that Claude Tag manages count here, such as a channel's own Bundle. A running session also keeps whatever it already copied from the repository.